A script that wants to print a generated report from the Claude Files API needs its contents as text, while one that hands the contents to a binary parser needs bytes. In Python, download the file with `client.files.download`, which works only when the code execution tool or a skill produced it and never for a file you uploaded. Then call the matching method on the result:

```python
file_content = client.files.download(file_id)
print(file_content.text())
```

For bytes, write `file_content.read()` instead. Keep the parentheses in either case, since `text` and `read` are methods. The third option, `write_to_file(path)`, stores the download on disk.